**Skills load, but CLAUDE.md does not: the added-directory case**

If Claude Code picks up a sibling directory's skills yet hasn't loaded that directory's CLAUDE.md or `.claude/rules/` files, this is the expected result for a directory added by flag or command. Skills come along with the directory, while instructions and rules wait on an environment variable named `CLAUDE_CODE_ADDITIONAL_DIRECTORIES_CLAUDE_MD`, which has to be set first. The behavior is the same for both the `--add-dir` launch flag and the `/add-dir` command.